**When the Slack pairing needs a separate Claude organization**

A second Claude organization can hold the Slack pairing for Claude Tag (Claude in Slack, Team and Enterprise plans) when the main one doesn't permit the product. Your account team is the place to ask about it. One setting that creates this situation, and that the separate organization must not have, is Anthropic's HIPAA configuration for Claude Code and Cowork in local mode. The separate organization doesn't change eligibility: Claude Tag isn't a HIPAA-eligible service, and protected health information must not be submitted to it.